# How to send a Managed Agents user message on Claude Platform on AWS

These steps post a `user.message` event, with curl, to a Claude Managed Agents session on Claude Platform on AWS through the beta Send Events endpoint.

1. Build the URL. The AWS region belongs in the hostname: `https://aws-external-anthropic.$AWS_REGION.api.aws/v1/sessions/$SESSION_ID/events`.
2. Add the version and beta headers, `anthropic-version: 2026-10-21` and `anthropic-beta: managed-agents-2026-04-01`. The Claude API and Google Cloud (Anthropic managed) calls send the same pair.
3. Sign the request with AWS SigV4, which takes the place of an Anthropic API key. Pass `--aws-sigv4` with the region and the name `aws-external-anthropic`, give the access key ID and secret to `--user`, and put the session token in `x-amz-security-token`.
4. Name the workspace in the `anthropic-workspace-id` header.
5. Supply the JSON body, an `events` array that holds the message.

```bash
curl https://aws-external-anthropic.$AWS_REGION.api.aws/v1/sessions/$SESSION_ID/events \
    -H 'Content-Type: application/json' \
    -H 'anthropic-version: 2026-10-21' \
    -H 'anthropic-beta: managed-agents-2026-04-01' \
    --aws-sigv4 "aws:amz:$AWS_REGION:aws-external-anthropic" \
    --user "$AWS_ACCESS_KEY_ID:$AWS_SECRET_ACCESS_KEY" \
    -H "x-amz-security-token: $AWS_SESSION_TOKEN" \
    -H "anthropic-workspace-id: $ANTHROPIC_AWS_WORKSPACE_ID" \
    -d '{
          "events": [
            {
              "content": [
                {
                  "text": "Where is my order #1234?",
                  "type": "text"
                }
              ],
              "type": "user.message"
            }
          ]
        }'
```

`$AWS_REGION` appears twice, once in the host and once in the signing string. A body written for the Claude API can be reused in step 5 without edits, because the three platforms' calls differ only in URL, authentication method and the way the workspace is identified.